**Q: One of my Keycloak tests for Claude Managed Agents grants failed and I fixed it. I only need to rerun that one, right? And is testing a one-time thing?**

No to both. For a Keycloak realm that accepts workload authorization grants from a self-hosted Claude Managed Agents deployment, a failed test means fixing that check and then running every test again. The tests must also be repeated after any upgrade.

Schedule those reruns for a time when no agent is working. Changing the MCP server's URL in the scope mappers, changing the **Custom audience mapping** value, and replacing the `jwt-claim-enforcer` claim name can each stop any agent. The one exception is the role removal test, which takes a role from the test agent's user.